**We moved our server to a new hostname a while ago and left a redirect on the old one. The dispatcher still points at the old name. Won't it just follow along after we upgrade self-hosted Claude Managed Agents from 0.16.0 on Kubernetes?**

It won't. The new dispatcher, the component that manages sandboxes on Kubernetes, doesn't follow redirects, so its requests can fail when `ANTHROPIC_BASE_URL` answers with one. For upgrades from 0.16.0 or earlier, set that variable to your server's final address.

Don't make the edit on a live dispatcher, because changing its `ANTHROPIC_BASE_URL` or proxy while it runs can make it delete sessions' files. Stop the dispatcher and its sandboxes first, and confirm that reading a session through the new address returns `200`.